A developer is writing an internal reference table of Claude Platform features for colleagues who build marketing automation agents. The table has one row per feature and copies each published data handling status. He has filled in the row for Claude Managed Agents, and is unsure whether the rules that gate tool calls need a separate answer in the HIPAA column.

They share the same answer. Claude Managed Agents (beta) is not eligible for HIPAA, and that status covers all of its sub-features. Permission policies, which control which agent toolset, MCP toolset and custom tool calls can run, are among them.

His table should therefore read "Not eligible" for Managed Agents and "Not eligible" for permission policies. The entry holds whether an agent uses `auto`, `always_ask` or `always_allow`, because those policies govern when tools run and all belong to Managed Agents.